Jonah inherited the Slack setup for Claude from a colleague who moved teams. He has started a spreadsheet to track which warehouse login goes to which address and where each one is in effect, filling it in by asking around.

Claude Tag already shows this on each connector's page. A connector gives Claude its own credential for a tool, such as a warehouse service account, so Claude can act in that tool from Slack channels. On the connector's page, the **Access from** table lists each credential along with the hosts it's sent to. The table's **Used at** column shows where that credential applies.

Jonah finds his connectors on the **Claude's connectors** tab; they're managed in **Organization settings > Claude Tag**, under **Claude's access**. Reading the table is also a way to verify a newly added connector. Adding one requires the **Owner** role or the **Claude Tag Admin** permission.